An Agent Skill, the filesystem-based package of expertise that Claude uses on Claude Platform, can bundle content with no practical limit, because a file costs zero tokens until it is accessed. Dozens of reference files, large datasets, comprehensive API documentation and extensive examples can all be included. Claude reads just the files that the current task needs. If that is the sales schema alone, it is the one reference file loaded, and everything else remains on the filesystem.